The monthly bill is the sanity check for an estimated Claude API cost baseline, meaning a cost-per-task figure worked out from code and token counts when measured history isn't available. If any monthly bill is known, compare the estimate with it. When the two diverge, the usual cause is that the estimate treated the workload as single-turn and missed how conversation history grows over a multi-turn exchange. A bill figure read off the Console is enough for this comparison.